Adspirer Marketing Analytics & Attribution is read-only by design. The Claude marketplace plugin can read and analyze a user's advertising and analytics data, but it cannot create, modify, pause or spend anything. Users who need to execute campaigns are directed by its listing to three other offerings: Adspirer Search Ads, Social Ads or Retail Media Ads.